**How to find the Managed Agents binding in your SDK**

Anthropic's SDKs carry beta Managed Agents support for the `/v1/agents`, `/v1/sessions` and `/v1/environments` endpoints and for related resources. The spelling of the entry point varies by language, so look it up before writing code.

1. Open the GitHub repository for your language. Eight exist under the `anthropics` organization: `anthropic-sdk-python`, `anthropic-sdk-typescript`, `anthropic-sdk-java`, `anthropic-sdk-go`, `anthropic-sdk-ruby`, `anthropic-sdk-csharp`, `anthropic-sdk-php` and `anthropic-sdk-rust`.

2. Search the repository for `BetaManagedAgents`, `beta.agents`, `beta.sessions`, or the equivalent namespace in that language.

3. Match what you find to the expected shape:
   - Python, TypeScript and Ruby share two namespaces, `client.beta.agents` for agents and `client.beta.sessions` for sessions.
   - Java and Rust reach agents through method calls, written `client.beta().agents()`. Their related classes or types are named `BetaManagedAgents*`.
   - Go capitalizes the path as `client.Beta.Agents`, and its event types are named `BetaManagedAgents*`.

4. Read the method signatures in that repository and copy the parameter shapes from them.

Here `BetaManagedAgents*` is a naming pattern: it stands for names that begin with `BetaManagedAgents`. That shared prefix makes it a useful search term in Java, Rust and Go. In Python, TypeScript and Ruby, a search for `beta.agents` or `beta.sessions` matches the namespace directly.